**Design note: Claude Code changes for administrators, versions 2.1.224 and 2.1.225**

*Where sessions run.* On August 7, 2026, Claude Code 2.1.224 added self-hosted environments for Team and Enterprise plans. One command turned an organization's own machines or containers into a place where Claude Code web, mobile, and desktop sessions could run:

```bash
claude self-hosted-runner
```

*How plugins arrive.* A machine without git or npm could still install plugins after 2.1.224, through the new `archive` plugin source. It installed a plugin from a zip file over HTTPS, and SHA-256 pinning was optional.

*Where credential masking is configured.* Version 2.1.224 also added options that mask credentials in the sandbox: `extract` and `onExtractNoMatch` for structured env values, `decode: "jwt"` together with `maskClaims` for JWT-aware masking, and `awsPairs`/`sigv4` for AWS SigV4 re-signing. Two conditions applied. All of them needed `network.tlsTerminate`, and Claude Code honored them only from user settings, managed settings, or `--settings`. An administrator who wanted them applied could therefore place them in managed settings.

*How often users approve managed settings.* The approval prompt for managed settings stopped reappearing in 2.1.224 after a re-login or an organization switch, provided the organization's settings were unchanged.

*What users see at a spend limit.* Claude Code 2.1.225, released August 8, 2026, brought gateway spend-limit support to the usage warning. The limit-reached message named the cap, the time it would reset, and the operator's message. This required the gateway itself to be on 2.1.225, so a rollout plan had to include the gateway upgrade along with the client upgrade.